**Telling users how to install and configure a command**

To get a Claude Code slash command that ships in a plugin, a user installs the plugin with `/plugin install plugin-name`. To adjust its settings, the user may create an optional Markdown file, `.claude/command-name.local.md`, and write values such as `default_arg: value` and `enable_feature: true` as YAML frontmatter between `---` lines. These names are stand-ins for a real plugin, command and options. Both instructions appear in the README template supplied by the command-development skill of the plugin-dev plugin in anthropics/claude-plugins-official.